A biology teacher once taught from an answer key whose energy figures did not add up, and a student caught the mistake in front of the class. Now he checks every number, and he also wants notes on likely mistakes that say more than "students may struggle."

The `k12-lesson-plan-creation` skill for Claude for Teachers (anthropics/k12-teacher-skills on GitHub) tells Claude to verify every computation by working it. Answer keys, worked examples and any quantitative chain the lesson builds on must produce the numbers the materials state. The examples in its output contract are an energy pyramid's levels, a ratio table's entries and a coin total. Two related rules cover teacher notes. They read as finished sentences, and a predicted error names one specific wrong answer that a real student would produce.